A microbiologist already logs in to her lab's Linux workstation from a terminal every morning, and her building's firewall blocks most other ways in. She wants Claude to run analyses on that workstation, where her sequencing data lives.

Claude Science, which runs analysis code from a chat in Claude, can connect over SSH from the Claude desktop app to Linux machines and Apple silicon Macs. SSH fits when a firewall blocks remote control, the recommended HTTPS connection, or when you already use SSH.

She should weigh the access first. Over SSH, Claude can run shell commands as her, with no sandbox to limit which files and sites they reach. It can do anything she can on that machine, including changing and deleting files. In **Auto** mode, Claude doesn't ask before each command, but an automated safety check reviews the command first.